Before a developer starts deep debugging of a Zoom Meeting SDK integration built in Unreal, a short round of preflight checks can be run first. Anthropic's knowledge-work-plugins repository carries such a checklist in its partner-built Zoom plugin, at `skills/meeting-sdk/unreal/RUNBOOK.md`. The skill is entered through `SKILL.md`, so this file is not required; it is a recommended operational convention. Its title is the Meeting SDK Unreal 5-Minute Preflight Runbook.